A podcast network keeps a style sheet with show names, host spellings and episode formats. Producers want Claude in their Slack channel to have it every time, and the developer is building a form to maintain it.

The fit is the `instructions` setting of the Claude Tag API (beta, Claude Enterprise organizations only): standing guidance that Claude reads in every session. The form should enforce the limit of 8,192 characters, counted after leading and trailing white space is trimmed.

```json
{"settings": {"instructions": "Use each show's full title on first mention."}}
```

An empty form field needs care, because sending blank instructions clears them. If the producers didn't mean to change the text, the form should leave `instructions` out of the request. A Bundle's instructions, labeled **Instructions** in claude.ai, are separate from these settings.